**Three hundred copies of the same connector**

A sales operations administrator finds that three hundred account managers each run their own copy of a program that links their AI assistant to an online customer database. It touches nothing on the laptops; it only calls the vendor's web API. Updating all those copies takes weeks.

The program is a Model Context Protocol (MCP) server running locally, and it has no reason to be local. An MCP server that needs no local access, such as one that only wraps a SaaS API, should be deployed as a centrally managed remote server instead of running on every laptop. The administrator then has one instance to patch, audit and control instead of hundreds.

The test to apply fleet-wide is whether a server requires local access. Hardening a remote or hosted MCP server is a different topic from securing local ones, with different controls.